Wen is fixing a bug in a Claude Code plugin that she also has installed from a marketplace. To test her edits, she has been uninstalling the published plugin first and reinstalling it afterward, worried that the two copies with the same name would clash.

Since Claude Code 2.1.74, released on March 12, 2026, that step is unnecessary in most cases. The release changed the `--plugin-dir` flag so that a local development copy overrides an installed marketplace plugin of the same name. Wen points the flag at her working folder:

```
claude --plugin-dir ./my-plugin
```

There is one exception. If managed settings force-enable that plugin, the local copy does not override it. Wen should check for that case if her edits don't show up.